Manuals split into numbered parts are how two states organize Medicaid policy, per `state-policy/STATES.md`, the checklist of the fraud-detection skill in Anthropic's healthcare plugin. In one, about 50 type-specific manuals each carry 130 CMR regulations in Subchapter 4 and codes in Subchapter 6, with every document offered as both PDF and DOCX; this is the MassHealth Provider Manual Series in Massachusetts. In the other, 22 manuals arranged by service have Chapter I–VI PDFs with revision dates in their URLs and share Chapters I and III; this is Virginia's DMAS MES library.